Not every Claude Tag setting is lost when a Terraform configuration omits it. The Anthropic provider clears five omitted settings (`enabled`, `instructions`, `model`, `environment_id`, `guest_policy`) on Slack channels and workspaces managed through the beta Claude Tag API for Claude Enterprise organizations. A channel's reply mode is outside that group: an apply that doesn't mention it leaves the existing value in place. Its name is `reply_mode`.